Several evaluators can judge different quality dimensions at the same time inside a single generate-and-refine loop. Likewise, a fixed-order pipeline can run multiple independent operations together at one stage before moving on. Both designs put parallel processing inside another pattern, the first in an evaluator-optimizer workflow and the second in a sequential one. Anthropic gives them as examples of nesting in its March 5, 2026 workflow patterns article, which says the three patterns are not mutually exclusive.